A new business development rep, two weeks into the job, is about to connect her company's sales records to Claude. She wonders whose records will come back when she asks a question: hers, or those of everyone at the company. The records are in Salesloft, and the Salesloft listing on the Claude marketplace addresses the point directly.

The listing states that the integration is "Secured with OAuth 2.0 and role-scoped permissions so you only see your own data." It names two mechanisms. One is OAuth 2.0. The other is role-scoped permissions, meaning access that is limited according to a user's role. By the listing's account, the result is that when she asks Claude about deals, accounts, contacts, conversations or pipeline status, the Salesloft data she sees is her own.